A freelancer maintaining a Model Context Protocol (MCP) client for a design studio sees something odd in the logs. The studio's sign-in service identifies itself in its redirects, yet its metadata never says that it does. He wonders whether to ignore the value.

He should compare it. In the MCP authorization specification (version 2026-07-28, for HTTP-based transports), whenever an authorization response contains the `iss` (issuer) parameter, the client compares it to the issuer it recorded from validated metadata before the redirect. The method is simple string comparison (RFC 3986 Section 6.2.1). This holds whether the metadata field `authorization_response_iss_parameter_supported` is `true`, `false` or absent.

Comparing without the advertisement applies the local-policy provision of RFC 9207 Section 2.4. It accommodates authorization servers that emit `iss` before they update their metadata, which matches what the freelancer sees.